Couples using a wedding seating planner refine their chart over several visits. Because the chart file that Claude wrote vanishes between calls, the developer pastes its contents into every new prompt.

The Claude API's code execution tool keeps files in a container, a sandbox that later requests can reuse. In the Python SDK, the ID from an earlier response goes in the top-level `container` argument of `client.messages.create()`:

```python
client = anthropic.Anthropic()
tools = [{"type": "code_execution_20250825", "name": "code_execution"}]

response1 = client.messages.create(
    model="claude-opus-5-6",
    max_tokens=4096,
    messages=[{"role": "user", "content": "Save a chart with tables 1-8 to '/tmp/seating.txt'"}],
    tools=tools,
)

response2 = client.messages.create(
    container=response1.container.id,
    model="claude-opus-5-6",
    max_tokens=4096,
    messages=[{"role": "user", "content": "Add table 9 to '/tmp/seating.txt'"}],
    tools=tools,
)
```

The `container` argument sits beside `model` and `messages`, outside the tool definition. Containers expire 30 days after creation. A request that references an expired one returns an error, and resending it without `container` provides a new container.